**Q: My guess is that Claude won Gradial's tests because it got the content right more often than rival models. Is that what happened?**

Not quite. In Gradial's evaluations, the leading models all achieved near-perfect content accuracy. Claude differentiated itself in structural awareness, meaning how it handled placement within complex design systems. In Anthropic's case study on Gradial's use of Claude Opus 4.7, CEO Doug Tallmadge said: "On tasks requiring precise component nesting, like placing a content card inside a specific sub-container rather than a generic parent element, Opus often demonstrates better understanding of existing page structure." He called that structural intelligence critical in enterprise environments where design systems and customer journeys are complex. The other capability that set Claude apart was its 1-million-token context window.